A property manager attaches a store of maintenance history to an agent that runs each morning. He wants to tell the agent what the store is for and how entries should be written, and he has drafted three long pages of guidance.

In the Anthropic Terraform provider, the `anthropic_beta_deployment` resource offers `resources.memory_store.instructions` for this. It is per-attachment guidance for the agent on how to use that particular memory store, and it is rendered into the memory section of the system prompt. The limit is 4096 characters, so his draft must be cut to fit:

```terraform
memory_store = {
  memory_store_id = "memstore_..."
  instructions    = "Log each repair by unit number and date. Check past entries first."
}
```

Because the guidance is set per attachment, it sits in the same `memory_store` block as the store's ID.